A veteran estimator is handed a summary of a customer's request for pricing at 50, 250 and 1,000 pieces. He distrusts summaries, since he can't tell where the numbers came from or whether someone blended the quantities.

Two rules in the customer-inquiry-intake skill, part of the Claude for Manufacturing plugin, address those doubts. First, every extracted field carries its source, meaning which file and which page, so he can verify it without re-reading the package. The skill's reasoning is that an estimator who cannot trace a number will re-derive all of them, and then nothing has been saved.

Second, Claude never averages a quantity range or a set of price breaks. Setup cost amortizes across quantity, which is why unit price drops with volume. His three quantities stay on the intake form as separate values.